The prompt generator notebook of the Claude Cookbook is stored as `misc/metaprompt.ipynb` on the `main` branch of the GitHub repository `anthropics/claude-cookbooks`. It contains the metaprompt recipe, which generates a first draft prompt for someone who has none. Google Colab opens the notebook at this address:

```
https://colab.research.google.com/github/anthropics/claude-cookbooks/blob/main/misc/metaprompt.ipynb
```

The owner, repository, branch and file path all appear in the link, after the Colab host name.